**Q: Am I right that lead-finder only looks at the extremes of my customer list and skips the average ones?**

Yes. After ranking customers by value (total revenue times tenure in years, discounted for slow payment), the lead-finder skill in Anthropic's Small Business plugin takes the top 25% and the bottom 25% and compares those two quartiles. It ignores the customers between them; the skill's reference guide says plainly, "The middle tells you nothing." This split is the third of five steps in deriving an Ideal Customer Profile, the description of what the best customers look like. The step after it searches for the dimensions on which the top and bottom groups differ.